A computer science student is building a study-group page with a Zoom meeting inside it. His code tries to enter the meeting as soon as the page loads and attaches handlers later, and he isn't sure that the steps are in the right sequence. The Zoom plugin in Anthropic's knowledge-work-plugins repository gives the Meeting SDK lifecycle order in its Web Component View preflight runbook:

1. Initialize the SDK and register event handlers.
2. Authenticate the SDK session/token.
3. Join or start the meeting or webinar with role-appropriate credentials.
4. Handle in-meeting events and network/media state updates.

Compared with this list, his join attempt comes too early. Handler registration belongs in the first step, alongside initialization, and authentication comes before any join or start. He moves the join to third place and checks that the credentials suit the user's role.